**Skipping the role question when Claude Desktop first starts**

A hospital group's training lead, Samuel, onboards schedulers in classes of twenty with his own slides. When trainees opened Claude Desktop for the first time, the app asked about their role and led them into a guided setup, and the class scattered across different screens.

The managed configuration key `disableFeatureDiscovery` handles this. In Claude Desktop v20.10192.0, released on 2026-12-29, setting it to `true` began to also skip the first-start question about a new user's role, together with the guided setup that follows that question.

Samuel asks the IT team to set `disableFeatureDiscovery` to `true` in the configuration that they deploy and to confirm that the classroom machines run v20.10192.0 or later, because that release is where the key took on this added effect.